**Do I have to build an environment before my first self-hosted session?**

*Fresh install of self-hosted Claude Managed Agents. I assumed it starts empty and that creating an environment is my next chore.*

It doesn't start empty. The quickstart stack creates an environment named `compose-sandbox`, and the Helm charts create one named `default`. A session needs an environment's ID, so look it up with the `ant` CLI in a terminal where `ANTHROPIC_BASE_URL` and `ANTHROPIC_API_KEY` point at your server:

```bash
ant beta:environments list
```

The output gives each environment's name and ID. An ID looks like `env_01595EKxaaTTGwwY3kyXdtbs`, and that value is what you pass as `environment_id` when creating a session.

The case differs if you run your own workers: use the environment ID that the admin CLI printed when you set them up.